Four services at a pharmacy-school flashcard company call the Claude API, written in TypeScript, Java, Ruby and Rust. The platform lead wants every one to have a second path for when a request is refused, and hopes each team can start from working code.

The feature to look up is refusal fallback, also found under the parameter name `fallbacks`. Runnable example programs for it sit in the `examples/` folder of seven Anthropic SDK repositories: Python, TypeScript, Java, Go, Ruby, C# and PHP. Three of the teams are covered:

- `https://github.com/anthropics/anthropic-sdk-typescript`
- `https://github.com/anthropics/anthropic-sdk-java`
- `https://github.com/anthropics/anthropic-sdk-ruby`

Rust is the exception. The `anthropic-sdk-rust` repository ships other runnable examples but none for refusal fallback, so the lead should not assign that team the same "start from the example" task. The seven sets cover client-side middleware registration, fallback state and the server-side `fallbacks` parameter.